**Q: What goes in `skill_id` for Anthropic's built-in skills? Do they have `skill_...` IDs I need to look up?**

There's nothing to look up. In the `skills` array of a Claude Managed Agents (beta) agent, each entry has a `type` and a `skill_id`, and the identifier's form depends on the type:

- With `type` set to `anthropic` (pre-built skills), `skill_id` is the short name, such as `xlsx`.
- With `type` set to `custom` (workspace-authored skills), `skill_id` is the `skill_*` ID returned when you created the skill.

In Python:

```python
skills=[
    {"type": "anthropic", "skill_id": "xlsx"},
    {"type": "custom", "skill_id": "skill_01AbCdEfGhIjKlMnOpQrStUv"},
]
```

Other SDKs spell `skill_id` differently: `skillId` in Java, `skillID` in PHP, and `SkillID` in C# and Go. C# and Go also use `Type` and `Skills`.